**When an angry customer writes in, the decision about a refund or discount stays with me, correct?**

Correct. For an unhappy customer, the inbox-manager skill in Anthropic's Small Business plugin tells Claude to draft neither the fix nor an offer, because compensation and blame are owner decisions. Claude drafts the acknowledgement and gets it to the owner fast. The skill's example reads:

```
Hi Marisol,
Sorry — that shouldn't still be cycling after we were out. I'm looking at it
now and I'll call you today.
Thanks, Ray
```

Claude then flags the email in "needs you" so that the owner actually follows up, which here means making the call.